A backend developer at a logistics firm spends her day in a terminal and an IDE, and she keeps switching to a browser to check how to call Anthropic's models correctly. She wonders whether the tools she already has could know this for her.

Anthropic announced that four companies were bundling the claude-api skill into their products: CodeRabbit, JetBrains, Resolve AI, and Warp. The claude-api skill is a package of knowledge about writing code against the Claude API. The stated aim of the bundling was to give developers production-ready Claude API code wherever they build. Warp and JetBrains IDEs now have the skill in them, so if she uses either, she can ask Claude there for help with her API code without adopting a new tool.